What the Claude Code Analytics API tracks is Claude Code usage on the Claude API, and only that. A developer who signs in to Claude Code with a Claude subscription, such as Pro, Max, Team, or Enterprise, has that usage attributed to their claude.ai organization instead. This Admin API endpoint doesn't return it, so the developer's subscription sessions, commits, and token counts are absent from the results.